# Worked example: three errors while setting up Claude Code on Microsoft Foundry

Priya configures the Claude Code CLI on a new workstation to use her team's Microsoft Foundry resource. She meets three errors in turn.

**First attempt.** Claude Code reports "Failed to get token from azureADTokenProvider: ChainedTokenCredential authentication failed". The machine has no Microsoft Entra ID configuration and no API key. Priya can either configure Entra ID on this environment or set `ANTHROPIC_FOUNDRY_API_KEY`. She chooses the key, copies it from the Foundry portal, and substitutes it for the placeholder below:

```bash
export ANTHROPIC_FOUNDRY_API_KEY=your-azure-api-key
```

**Second attempt.** The error is now `DeploymentNotFound`. A deployment is a named Claude model created in the Foundry resource, and this error can signal that the model name Claude Code sent fits none of them. Priya finds that her pin, `ANTHROPIC_DEFAULT_OPUS_MODEL`, says `opus-latest`, while the resource's deployment is named `claude-opus-4-8`. She corrects it:

```bash
export ANTHROPIC_DEFAULT_OPUS_MODEL='claude-opus-4-8'
```

**Third attempt.** The name now matches, but the API rejects the request with `The requested model is not available from any serving location permitted for this request`. The response to this message is to change to a deployment of an earlier model version, editing the spot where the model was set or pinned. Priya pinned hers in the environment variable, and the resource also has an Opus 4.7 deployment named `team-opus-47`:

```bash
export ANTHROPIC_DEFAULT_OPUS_MODEL='team-opus-47'
```

She then starts `claude` again from her project directory, and Claude Code reads the updated variables from the environment.